A developer at a small consultancy has been asked to let Claude work with the firm's Zoom data, and she is unsure whether connecting it through Zoom's MCP servers is even the right approach. She also wants a plan before she changes anything.

The setup-zoom-mcp skill addresses both questions. Its stated purpose is to decide when Zoom MCP is the right fit and to produce a safe setup plan for Claude. It belongs to the partner-built Zoom plugin in Anthropic's knowledge-work-plugins GitHub repository, at `partner-built/zoom-plugin/skills/setup-zoom-mcp/SKILL.md`. That plugin helps with planning, building and debugging Zoom integrations, and it defines its bundled Zoom MCP connectors in `.mcp.json`. She installs the plugin directory as a local Claude plugin, then runs `/setup-zoom-mcp` with a description of her use case.